**Go and Rust folks: what do I match on for the Claude API's monthly spend cap error?**

The error code `enforced_spend_limit_reached` is represented in the Go SDK as `anthropic.ErrorCodeEnforcedSpendLimitReached` and in the Rust SDK as `ErrorCode::EnforcedSpendLimitReached`. Handle it before any broader case, because the Messages API sends this code with HTTP 429 and a general 429 case would match it as well.

Those identifiers also work for streaming. An error event in a started stream reaches Go as `*anthropic.Error` and Rust as `StreamError::Event`, and it can carry an error code. Call `ErrorCode()` in Go or `error_code()` in Rust, then compare the result with the value for your language.